The `speed` setting is how a developer opts in to fast mode, the Claude Platform feature that gives higher output tokens per second on supported models at premium pricing. The value to set is `speed: "fast"`, and where it goes depends on the product. With the Messages API, it belongs on the request itself. With Managed Agents, it belongs on the agent's model object. Microsoft Foundry works differently, using deployments of `-fast` model IDs with `speed` left out.